**Q: Our agent ships to several clouds, and I'd like one model choice that has task budget support everywhere. What are the candidates?**

Six models qualify: Claude Opus 5.5, Claude Opus 5, Claude Opus 4.8, Claude Sonnet 5.6, Claude Sonnet 5.5 and Claude Haiku 5.5. Each supports task budgets, the beta Messages API feature that sets an advisory token budget for an agentic loop, on every platform offering it. Those platforms are the Claude API, Claude Platform on AWS, Claude Models on Google Cloud (Anthropic managed and Google managed) and Microsoft Foundry (hosted on Anthropic and hosted on Azure). The Azure-hosted Foundry list is the limiting one, since it contains exactly these six. Claude Opus 5.6, for instance, drops out because it isn't listed there.